**Q: 40 staff, 25 Claude seats. Who gets invited first, and does the AI policy wait until everyone's in?**

Invite in waves, and don't hold the policy back. On a Claude Team or Enterprise plan with fewer seats than people, begin with the teams that use AI most, judging by the staff check-in (the questions you sent staff while drafting the policy). Let everyone else know when their turn will come. The AI use policy itself should apply across the whole organization from day one, including to the 15 people still waiting for a seat. If you'd prefer a structured pilot, the launch section of the Claude Enterprise Administrator Guide covers champions and phased rollout.